"Prefer State References" and "Treat Statefulness as a Last Resort" are the second and third design principles of SEP-2575, a Model Context Protocol (MCP) proposal created on 2025-06-18. The second applies when a fully stateless exchange is not practical: references to state should then be passed in every request. The third limits stateful logic and long-lived streaming connections, whose complexity should be accepted only when no simpler alternative exists to solve a critical use case.